**`configs.web_search` in the `anthropic_beta_agent` data source**

The block `tools.agent_toolset_20260401.configs.web_search` belongs to the `anthropic_beta_agent` data source, which the Anthropic Terraform provider (in public beta) uses to retrieve a Managed Agents agent. Five attributes make it up, all read-only. Two are lists of strings, `allowed_domains` and `blocked_domains`. One, `enabled`, is a Boolean. The remaining pair, `permission_policy` and `user_location`, are nested Attributes blocks.

```
tools.agent_toolset_20260401.configs.web_search
  allowed_domains    (List of String)
  blocked_domains    (List of String)
  enabled            (Boolean)
  permission_policy  (Attributes)
  user_location      (Attributes)
```